One hobbyist beekeeper built a Python script that asks Claude Opus 5.6 for seasonal hive plans. She would like the terminal to show a summary of the reasoning and then the plan, each printed as it comes in.

The Python SDK's stream object can be iterated directly, which yields every event. Filtering for `content_block_delta` and matching on the delta's type separates the two kinds of text:

```python
client = anthropic.Anthropic()

with client.messages.stream(
    model="claude-opus-5-6",
    max_tokens=20000,
    thinking={"type": "adaptive", "display": "summarized"},
    messages=[{"role": "user", "content": "Plan spring inspections for three hives."}],
) as stream:
    for event in stream:
        if event.type == "content_block_delta":
            delta = event.delta
            match delta.type:
                case "thinking_delta":
                    print(delta.thinking, end="", flush=True)
                case "text_delta":
                    print(delta.text, end="", flush=True)
```

Thinking text lives in `delta.thinking` and answer text in `delta.text`. Claude chooses whether to think, and on Claude Opus 5.6 the summary prints only once reasoning has ended.